**Troubleshooting: Claude Code still prompts in `bypassPermissions` mode**

**Symptom.** You run Claude Code in `bypassPermissions`, the permission mode intended only for isolated containers and VMs, and an action is prompted for or blocked.

**Cause.** The mode runs everything without asking, with a few exceptions. Deny rules still apply in it, and some actions aren't auto-approved in any mode. Compare the action with these cases:

- **An explicit ask rule matches the tool.** Exceptions exist, such as a bare `Bash` ask rule where sandbox auto-allow takes the place of the prompt.
- **Your organization set a connector tool to `ask`.** This holds in sessions where that setting reaches Claude Code.
- **The tool needs a person.** That covers the built-in `AskUserQuestion` tool and MCP tools marked `requiresUserInteraction`.
- **It is the first file transfer from your computer to a supporting connector.** Google Drive, Gmail, and Microsoft 365 are excluded from this case.
- **It involves the cross-session messaging safeguards or a subscription to MCP events.**
- **It is a dangerous removal.** This means a recognized `rm` or `rmdir` critical-path removal, or a Bash command flagged `Dangerous rm operation not ruled out`, apart from those that the auto mode classifier decides.
- **It is a PowerShell command flagged `could not fully check your permission rules`.**

**What you can do.** A `PermissionRequest` hook or a mod can approve some, though not all, of the actions that no mode auto-approves. For a critical-path removal, neither an allow rule nor a `PreToolUse` hook returning `"allow"` works. In `bypassPermissions` you can turn off the prompt for dangerous `rm` commands, and the sandbox's auto-allow mode can approve some removals in inline scripts. For flagged PowerShell, approve the prompt if you trust the command, or ask Claude to reword a command that was denied.